**Once the valuation is finished in the initiating-coverage skill, where does it go next?**

Two later tasks use it. In the initiating-coverage skill of the anthropics/financial-services repository, Task 3's valuation analysis feeds Task 4 (Charts), which creates discounted cash flow (DCF) sensitivity heatmaps, scenario comparison charts and the valuation football field, a chart showing each valuation method's low-to-high range. It then feeds Task 5 (Report Assembly), which integrates the valuation analysis into the final report. The skill describes Task 3's price target and recommendation as the foundation of the final investment recommendation in the equity research report.